A tutoring app routes its agents' model calls through a company proxy that uses the `bedrock-invoke` request format. The developer notices that replies from the proxy don't arrive as the model produces them.

That is the default for this format on a self-hosted Claude Managed Agents server with `inference.provider: gateway`. The setting `inference.gateway.streaming` decides whether the server sends the format's streamed call, which delivers replies as the model generates them. Its default depends on `inference.gateway.format`: `true` with `anthropic-messages`, and `false` with `bedrock-invoke` and `vertex-raw-predict`.

To get streamed replies, the tutoring team turns it on explicitly:

```yaml
inference:
  provider: gateway
  gateway:
    format: bedrock-invoke
    streaming: true
```

The environment variable for the same setting is `CMA_INFERENCE__GATEWAY__STREAMING`. A team whose proxy uses `anthropic-messages` already has streaming unless someone set the value to `false`.